**Q: Am I right that Claude's legal practice-area plugins run in Cowork and in the Microsoft 365 add-ins, with a lawyer still approving the output?**

You are. Anthropic's Claude for the legal industry guide says that each role it lists, such as Commercial Legal or Litigation Legal, can run as a plugin in Claude Cowork and the Microsoft 365 add-ins for desktop use with a human in the loop. Cowork is the desktop application where Claude works across local files and connected apps, and the add-ins put Claude inside Word, Outlook, Excel, and PowerPoint. Lawyers stay in the workflow, reviewing and approving the agent's outputs before anything moves downstream.